The math-olympiad skill gives a concrete reason for never skipping its deep-mode step after an abstention: problems with √n or log n answers are often invisible to pure reasoning, because the optimal structure is the asymmetric one. It also tells the deep agent how to use small-case computation: "If n≤10 brute force reveals a pattern the tight-budget solvers missed, that pattern IS the proof structure." The tight-budget solvers are the earlier agents that work by reasoning alone.